Manual testing with real assistive technology, such as the screen readers VoiceOver or NVDA, finds accessibility problems that an audit run by Claude through a skill cannot detect. The audit is therefore presented as a starting point and not as the whole check. This caution is stated by the accessibility-review skill itself, which performs WCAG 2.1 AA audits as part of the Design plugin in Anthropic's knowledge-work-plugins repository.